The template on Noah's MCP server for recipe documents reads, in full, "make this look nice". He tried it once on a short soup recipe, liked the outcome and considered the job finished.

Two practices for MCP prompts, the ready-made instructions that servers return to clients, apply here. First, a prompt should contain detailed, specific instructions rather than a vague request. A Markdown formatting prompt, for example, states the goal, gives the document's id, asks for headers, bullet points and tables as necessary, and names the 'edit_document' tool. Second, a prompt should be tested thoroughly with different inputs. Noah should rewrite his line at that level of detail, then try it with long, short and untidy recipes. The MCP Inspector shows the messages generated for each parameter value.